The `evaluation` field on Claude Managed Agents tool-use events names the permission policy behind an outcome, but events recorded before the field existed do not have it. For those events, infer the policy from the top-level `evaluated_permission`:

| `evaluated_permission` | Policy to read |
|---|---|
| `"allow"` | `always_allow` |
| `"ask"` | `always_ask` |

A `"deny"` with no `evaluation` is a separate case, which occurs when the agent names a tool that isn't enabled in the session.